**Got my Snowflake token. Where do I plug it into Claude Tag?**

As an admin, open **Organization settings > Claude Tag > Claude's connectors** (https://claude.ai/admin-settings/claude-tag?access=connectors). Then:

1. Click **Add**.
2. Select **Snowflake**.
3. Fill in the connect form with the programmatic access token and your Snowflake account's host.
4. Click **Connect**, which saves the connector.

Before that last click, know that the first credential added for a service from the **Claude's connectors** tab is on in every workspace and channel the moment it's saved. If you want Snowflake available in fewer places, check where a new connector applies before you click **Connect**.